Sending a request for a signature, building a pre-filled document from a template, checking the status of an invite and fetching a signed file can all be requested from Claude in ordinary words. A plain-language description of the need is the input, and Claude performs the action. The component that makes this possible is the SignNow MCP server, which connects Claude to a SignNow account.